Mid-conversation changes on the Claude API add a requirement when combined with `fallbacks`, the server-side fallback (beta) field that retries refused requests. Each listed model must support `system` messages, and Claude Sonnet 5 doesn't. Per-message effort is a `system` message, so the same requirement applies to it. Claude Opus 4.8 ignores per-message effort, with no error.